**Shell handling in cloud and self-hosted environments**

Shell handling for async tools in Claude Managed Agents (beta) depends on the environment. In a cloud environment, all the scripts of a thread share the thread's shell. The server can delay a `bash` call until the running one ends, even when a different script made it. A call that waits for your confirmation doesn't hold the shell, so later calls can run first. In a self-hosted sandbox, several `bash` calls can be open at once, and the worker determines which shell runs each.